On his second day at a new job, Arjun is told to get comfortable with FINNY, a product he has never used. He has a how-to question, and the colleague who knows the answer is out until next week.

The FINNY connector for Claude gives him a route to FINNY's own documentation. With the connector, users can search the FINNY help center and read full articles. Arjun describes his question to Claude in plain language, asks it to search the help center, and then asks to read an article that matches. Because complete articles are available through the connector, he can read the whole explanation inside Claude. Two of the connector's listed tools are `search_help_center` and `get_help_article`.